# Review questions: preview servers in the Claude Desktop Code tab

These questions cover `.claude/launch.json`, the file that tells Claude Desktop how to run a project's dev servers for preview.

**An entry has no `port`. Which port is assumed?**
It is 3000. The field is a number giving the port that the server listens on.

**Which field deals with port conflicts?**
`autoPort`, which takes a boolean.

**The app needs local HTTPS on port 8443. How does the preview reach it?**
Set `url`, the address opened in place of `http://localhost:<port>`. A localhost `url` must be the origin alone, without a path or query, and its port must equal the entry's port.

```json
{
  "name": "my-app",
  "runtimeExecutable": "npm",
  "runtimeArgs": ["run", "dev"],
  "port": 8443,
  "url": "https://localhost:8443"
}
```

**Can one project define both a frontend server and an API server?**
Yes. Add one entry per server to the `configurations` array, and give each a `name` that no other entry uses.

**What can go in `env`, and what can't?**
Additional environment variables go there as key-value pairs, such as `{ "NODE_ENV": "development" }`. Secrets don't, because `.claude/launch.json` gets committed to the repo.

**Nobody has set `autoVerify`. What happens after Claude edits a file?**
Auto-verify runs, since it is on by default. Before completing its response, Claude takes screenshots, checks for errors, and makes sure that the change works.